**Q: Did letting Genspark's research run in the background for minutes actually save anyone time? I'd love a concrete case rather than a general claim.**

Anthropic's Genspark customer story gives one. A paying Genspark user wanted to compare credit cards against a long list of personal criteria and spent a week doing it with a traditional search engine. The user then handed the same question to Genspark's asynchronous agent, which did its research in a background workflow, and got the same conclusion in 15 minutes. The story offers this single user's experience while explaining why Genspark kept expanding its runtime, first to parallel queries and then to background workflows running for minutes: each expansion let the team tackle harder problems for users.